A product manager at a home security startup wants to publish a bold line about her product on the website this week. She has a lawyer she can reach but little of that lawyer's time, so any call needs to be short.

If she set herself up as a non-lawyer in the product-legal plugin from Anthropic's anthropics/claude-for-legal repository, the plugin's cold-start-interview skill says it will pause before steps that have legal consequences. It names three: clearing a launch, publishing a marketing claim, and approving a claim for external use. At such a step the plugin asks whether she has reviewed with an attorney, and it puts together a short brief so the conversation with that attorney is fast. This applies to both non-lawyer roles, with or without regular attorney access, and it is explained once during setup.